**I'm assuming the long memo is what the commercial-legal plugin gives me by default when it reviews a vendor contract, and that it gets filed somewhere instead of just sitting in the chat. Is that right?**

Yes on both counts. In the `vendor-agreement-review` skill of Anthropic's commercial-legal plugin (in the claude-for-legal repository), the full review memo is the default output. It has two possible homes. One is the record in your contract lifecycle management (CLM) system. The other is the Drive folder named in the house-style section of your team's practice profile, which is the file at `~/.claude/plugins/config/claude-for-legal/commercial-legal/CLAUDE.md`.